**`events/poll` errors (MCP Events extension)**

`events/poll` reports failure with a standard JSON-RPC error response, as accepted in SEP-3415 (Final, created 2026-10-05) for the MCP Events extension. The errors are `NotFound`, `Forbidden`, `InvalidParams` and `Unsupported`. Polling an event type name that the server has removed, for example, returns `NotFound`. There is no partial-success model, because each request carries only one subscription.